**Can we lock the Claude browser extension so employees can only use it with our company's Claude organization?**

Yes. Deploy the `forceLoginOrgUUID` Chrome enterprise policy, which limits which organization the Claude in Chrome extension can be used with. It does a different job from the other controls available to Team and Enterprise admins. The **Enable for your team** toggle in **Organization settings > Claude in Chrome** turns the extension on or off for your organization, and the allowlist and blocklist decide which websites Claude can access. When the question is which organization the extension can be used with, `forceLoginOrgUUID` is the policy to deploy.